In the mockup for a recipe app, every dish has a short title and the saved list is always full. Owen, the product manager, asks what a new user with nothing saved will see, and what happens to a title too long for its line.

His questions fall under content specifications, one of the areas that the `design-handoff` skill includes in a developer handoff. The skill, from the design plugin in Anthropic's anthropics/knowledge-work-plugins repository on GitHub, has Claude turn a design into a spec for engineers. It lists five content items: character limits, truncation behavior, empty states, loading states and error states.

The long title is a matter of character limits and truncation behavior, and the blank saved list is an empty state. Running `/design-handoff` with a Figma URL or design description starts the spec.